**Claude Code voice: works in local sessions as well as cloud ones, right?**

Right. Voice conversations with Claude in Claude Code on web and desktop work in both kinds of session, cloud and local. You are not limited to one type, so a local session can host a voice conversation and so can a cloud session. The way in is to select Talk to Claude within the session. Plan eligibility still applies, because voice in Claude Code is in beta on Pro, Max, Ultra, and Team plans.